**Q: Going by the name, I assume Doppel's Human Risk Management only covers human employees. Correct?**

Not quite. Doppel's Claude Marketplace listing says Human Risk Management hardens the people, AI agents, and workflows that attackers target, so its scope extends beyond human staff. The listing also says how the hardening is done: threats are turned into red-team simulations, training, and risk modeling. A red-team simulation is an exercise that imitates an attacker in order to test defenses. Human Risk Management is one of the defenses in Doppel, a social engineering defense platform powered by Claude, and it sits beside Digital Risk Protection and Email Security.